The partners vote on Thursday, and a principal named Aisha has diligence notes, a financial analysis and the agreed terms in separate places. She needs one organized document that the approving group can read.

That document is an investment committee (IC) memo, and the ic-memo skill in the Private Equity plugin for Claude drafts it. The skill produces a structured memo for PE (private equity) deal approval, synthesizing three inputs into a professional IC-ready document: due diligence findings, financial analysis, and deal terms. Those are the materials Aisha already has.

She can start with the plugin's slash command:

```
/ic-memo
```

Or she can follow the example prompt in the plugin's marketplace listing, substituting her own deal: "Draft an investment committee memo for our Series C investment in Acme Corp".